Asana AI Teammates follow a principle stated by Arnab Bose, Chief Product Officer at Asana: they "should be autonomous on execution, but humans own the decisions." Drafting a brief, triaging requests and flagging compliance gaps count as execution work, which an AI Teammate handles on its own. When a judgment call arises, it surfaces the decision to a human along with the context that person needs. Teams can adjust the degree of autonomy based on the stakes involved.